**The Scribe skill's implementation rule**

The Scribe skill in the partner-built Zoom plugin for Claude (anthropics/knowledge-work-plugins) gives a three-part implementation rule for Zoom Scribe, the file/storage transcription service under Zoom `AI Services`. First, use `scribe` for transcript generation. Second, use your own downstream pipeline for sentiment, classification, QA scoring or summarization. Third, do not infer undocumented real-time or analytics endpoints from blog phrasing alone. The rule responds to Zoom blog material that places Scribe inside wider voice-insights workflows.